**Q: I figured MCP tunnel routing was path-based, like `/docs` going to one server and `/tickets` to another. How do I set those prefixes?**

Routing in an MCP tunnel on Claude Platform (research preview) goes by hostname, so think in hostnames instead of path prefixes. Every Model Context Protocol (MCP) server that you expose receives its own hostname beneath your tunnel domain. A documentation server, for instance, could be reached at:

```
docs.<your-tunnel-domain>
```

The proxy, Anthropic's routing component running inside your network, uses the hostname of each request to choose the matching upstream MCP server. A ticketing server would get a second hostname under the same tunnel domain, and the proxy would tell the two apart by that name.